**Redraw throttling for `$.ui.invalidate` in a Claude Code mod**

`$.ui.invalidate` can be called as often as a Claude Code mod's data changes, because Claude Code throttles redraws of each render site, a place such as a pane or the band above the prompt. Calls arriving faster than the site's limit are coalesced into a single redraw. That redraw runs the `ui.render` hook once, and the hook reads the data as it stands at that moment. The latest value shows, the values in between don't, and an animation can't run faster than the limit.